# How to keep a local copy of an eligibility list current (User Profiles API, beta)

The Claude API's beta User Profiles API lets a platform register the end customers it serves. It also gives access to eligibility lists, which are published as a series of versions, each with its own `id` and a downloadable file. The three endpoints below can be called only by platforms that Anthropic has approved for this purpose.

**Step 1: Check for a newer version.**

```
GET /v1/user_profiles/eligibility_lists
```

List Eligibility Lists returns the versions of the list named by `policy`, with the newest first. Because of that order, sending `limit=1` is enough for a freshness check. Compare the `id` that comes back with the `id` of the version you hold. A different `id` means the newest version has changed.

**Step 2: Read the version.**

```
GET /v1/user_profiles/eligibility_lists/{eligibility_list_id}
```

Get Eligibility List reads a single version, chosen by its ID in the path.

**Step 3: Download the file.**

```
GET /v1/user_profiles/eligibility_lists/{eligibility_list_id}/content
```

Download Eligibility List returns the file belonging to that one version.

**Step 4: Verify the copy.** Measure the length of what you received and compute its SHA-256 hash. Compare the length with the version's `file.size_bytes` and the hash with its `file.sha256`. If either value differs, download the file again. A match on only one of the two is not enough to keep the copy.